A team that wants to rebuild Anthropic's example Claude support chatbot in a language other than Python should carry over the piece that talks to the Anthropic SDK. That piece is the `ChatBot` class. The chat screen is a different matter: it depends on Streamlit, a Python framework, and so the walkthrough gives it in Python alone. For testing the bot in Python, that screen is set up by the `main()` function in `app.py`, and the command `streamlit run app.py` starts it.